A no-commentary instruction tells an agent built on the Claude API to skip plans, notes, summaries and explanations between tool calls. It is worth testing as a latency lever when nobody reads that text, because the model writes output tokens one at a time and each unwritten token shortens the wait for the full response. There is a risk: commentary can help keep the model on track on long-horizon tasks. Measure accuracy separately on every model that the agent will run with before adopting the instruction.